Claude Opus 5, Claude Opus 4.x, Claude Sonnet 5, Claude Sonnet 4.6 and Claude Haiku 4.5 hold five independent sets of Claude API rate limits with matching per-minute numbers:

| Usage tier | Requests (RPM) | Input tokens (ITPM) | Output tokens (OTPM) |
| --- | --- | --- | --- |
| Start | 1,000 | 2,000,000 | 400,000 |
| Build | 5,000 | 5,000,000 | 1,000,000 |
| Scale | 10,000 | 10,000,000 | 2,000,000 |

The Opus 4.x label stands for four models sharing one set: Opus 4.8, 4.7, 4.6 and 4.5, the last of which is deprecated on the Claude API.